**Pooling every document that mentions an entity**

A node in the Claude Cookbook's knowledge graph notebook initially holds one line of description from the first document that mentioned it. A fuller profile needs the text of all documents tied to that node, each labeled `[title]` so Claude can tell them apart. The notebook's Python code collects them by matching titles in the `documents` list against `G.nodes[name]["source_docs"]`, where `G` is the NetworkX graph. Both `G` and `documents` are module-level and must already exist, because they are not arguments to the function that does this, `summarize_entity(name)`.

```python
docs_with_entity = G.nodes[name]["source_docs"]
excerpts = "\n\n".join(
    f"[{d['title']}]\n{d['text']}" for d in documents if d["title"] in docs_with_entity
)
```